**Q: I inherited a PHP app that now has to send its Claude requests via Microsoft Foundry. My instinct is `new Anthropic\Foundry\Client(...)`. Good?**

You have the right class, but change how you build it. `Anthropic\Foundry\Client` is the Anthropic PHP SDK's client for Microsoft Foundry, and the way to create it is the static constructor `Anthropic\Foundry\Client::withCredentials()`, called on the class rather than through `new`.

The instinct is understandable, because several other clients in the same SDK do use `new`, such as `new MantleClient(awsRegion: ...)` for Amazon Bedrock's `bedrock-mantle`. For Foundry, call `::withCredentials()`.